**Tool calls in parallel on Claude Platform: configurable in both directions?**

Yes. The capability is called parallel tool use, and it covers Claude's parallel tool calls. As the developer, you can enable those calls and you can disable them, so the same platform serves two kinds of application. A dashboard that gathers weather and traffic data from unrelated tools is a candidate for parallel calls. A workflow where you don't want calls made side by side is a candidate for disabling them. On and off are not the whole subject, though: parallel tool use also involves formatting the calls and paying attention to message history.